An indie game developer, Lucas, works in Claude Code on Opus 5.6 all weekend and notices that the conversation compacts at roughly 367K tokens, well short of the model's million-token window. Nothing is broken. His session uses `auto`, the default and recommended auto-compact window, which Anthropic tunes per model for the best cost and performance. The auto-compact window is how full the context can get before Claude Code compacts the conversation. On current models with a native 1M window (the Fable models, Sonnet 5 and later, Haiku 5.5, and Opus 4.7 and later), `auto` is 400K, and compaction runs at about 367K tokens, or later in some cases. Lucas can keep working without changing anything. If he once saved his own size, `/autocompact auto` returns him to the window tuned for his model.